# `anthropic.organization.id` and `anthropic.workspace.id`

`anthropic.organization.id` and `anthropic.workspace.id` are two of the common attributes that OpenTelemetry spans from the Claude API and the Anthropic SDK can have. Both are of type `string`. The first holds the organization ID. The second holds the ID of the workspace that the work runs in. Their `anthropic.` prefix marks them as Anthropic attributes.